# Four Endings Compared: What a Claude API Latency Search Owes the User

How a measured latency search ends decides what else may run. Such a search weighs many latency changes for a Claude API workload on an eval, against the baseline (the current setup). Its closing stages go from choosing the two results, through removing each kept change once, to the final re-run.

| Ending | How it is recognized | Closing stages |
|---|---|---|
| Plan done | Every lever in the plan has a measurement, and the sweep and the combinations have run | Run |
| Target met | With the user present, say so and ask whether to go on, recommending "stop here"; unattended, stop searching | Run |
| Reserve reached | Budget or time is down to what was held back | Run |
| User says stop | The user's word | Nothing more is billed; report what stands |

A plan with every lever measured but combinations still waiting is not done, since the sweep and the combinations must both have run.

One duty is shared by all four endings. The report names what was left: levers not tried, configurations not run and combinations not crossed. Beside each go its expected size and the cost to test it.

The search can also close with the baseline as both results, the best at no more than today's cost and the best within the cost limit. The finding is then "no changes recommended".

Where the user adopts a result, one check comes after the cutover: the production timing logs are read at the percentile that the search chose to measure.